Priya runs analytics at a small logistics company that has just moved its data to Databricks. She wants Claude to help her team write queries, and she wonders whether its guidance covers their platform and the report types they build every week.

The `sql-queries` skill covers both. It belongs to the data plugin in Anthropic's knowledge-work-plugins GitHub repository. Its Databricks SQL reference lists date/time functions, Delta Lake features such as time travel and merge, and performance tips. A separate part, "Common SQL Patterns", covers window functions, CTEs (named `WITH` steps) for readability, cohort retention, funnel analysis and deduplication.

The plugin is designed primarily for Cowork, Anthropic's agentic desktop application, and also works in Claude Code. It installs with:

```
claude plugin marketplace add anthropics/knowledge-work-plugins
claude plugin install data@knowledge-work-plugins
```